Filling in a spreadsheet of enclosure designs, a product designer has no weight for one option and is tempted to type 0 in the cell. The variant manifest contract in the claude-for-manufacturing plugin (GitHub repository anthropics/claude-plugins-official) wants the value left out. In a variant manifest, each design variant has a `properties` object of values with their units, like this:

```yaml
properties:
  mass: { value: 0.412, uom: kg }
  volume: { value: 152.6, uom: cm3 }
```

When a value in `properties` is absent, the `trade-study-report` skill, which scores the variants, reports that option as unscored on that criterion and never treats the value as zero. A variant with `mass: 0` reads as massless rather than unmeasured, and would win a lower-is-better weight criterion outright.